**Does listing RBAC group settings return the same object as retrieving one?**

*My helper function is typed for what `rbac_groups.retrieve` returns. I was going to feed it the items from `rbac_groups.list` too, since list and retrieve always return the same type. That holds for Claude Code managed settings, right?*

Not in this case. In the Anthropic Python SDK, the beta method below sends GET /v1/organizations/claude_code/managed_settings/rbac_groups and returns `SyncPageCursor[BetaClaudeCodeRBACGroupManagedSettingsSummary]`:

```python
groups = client.beta.organization.claude_code.managed_settings.rbac_groups
summaries = groups.list(**params)
settings = groups.retrieve(rbac_group_id)
```

The items in the list are of a summary type. `retrieve` returns a different one, `BetaClaudeCodeRBACGroupManagedSettings`, for a single RBAC (role-based access control) group. If your helper expects that type, call `retrieve` with the group's ID and pass it the result.